Chloé, a data analyst, keeps her reports in a folder that she reaches through a symbolic link. While working in a remote Claude Code session, she asks Claude to publish a report page. Previously the publish could stall on an approval card that she had no way to accept from there.

Publishing goes through the Artifact tool, and Claude Code 2.1.361 (January 6, 2027) changed how it treats links. The tool refuses a publish through a symbolic link and tells Claude to retry from the real path, instead of asking on a card that remote sessions can't always approve.

On that version, a refusal of Chloé's linked path is expected behavior, and the publish has to be retried from the file's real location. She can also give Claude the real path in her request.